Mei, a backend engineer, enjoyed building agents but wanted to know how hers would compare with other people's under identical conditions. Reading the Code w/ Claude 2026 Tokyo program, she found the page for the agent battle session, which describes it as a "head-to-head agent build-off on a shared game harness."

The format has three steps. A participant builds an agent, submits runs, and then watches the results arrive: scores and a live game feed stream to a leaderboard on the big screen. The shared harness is what suited Mei's question, since every entrant's agent plays on the same game setup. The goal is relative to the other people present, and the session page puts it as a challenge: "Can you build the top-performing agent in the room?"